**Q: I figured that once the Claude apps gateway saw our primary provider fail, it would skip it for a while. During an outage, though, every request was slow. What's going on?**

The gateway doesn't skip a failed upstream. When `gateway.yaml` lists several upstreams (destinations for model requests), they are tried in order. While one is down, every request that reaches it still tries it and waits for it to fail before moving on.

The wait for a response to start is `timeouts.upstream_ttfb_ms`, 120 seconds by default, on `provider: anthropic` upstreams, and up to one hour on other providers. On gateway v2.1.295 or later, setting `timeouts.upstream_ttfb_ms` shortens that hour for streaming requests only.